A driver describes a new car to a Claude insurance chatbot, leaves the chat, and returns with a follow-up question. For the conversation to have continuity, the service behind the chatbot needs to have maintained the earlier context while the user was gone. In the HTTP service that wraps a deployed Claude support agent, the characteristic responsible for holding on to that context is called context retention.